Lucía runs automation for an architecture firm and has several similarly named credentials in one vault. After retiring one, she wants to see from the reply which outside server it pointed to.

The credential object returned by the Claude API's beta Archive a Credential endpoint, `POST /v1/vaults/{vault_id}/credentials/{credential_id}/archive`, has an `auth` object. In the example response it looks like this:

```json
"auth": {
  "mcp_server_url": "https://example-server.modelcontextprotocol.io/sse",
  "type": "static_bearer"
}
```

The `mcp_server_url` field holds the address of an MCP server, here `https://example-server.modelcontextprotocol.io/sse`, and `type` is `"static_bearer"`. The secret itself is absent, because sensitive fields are never returned in responses. For a credential shaped like this example, Lucía can compare `mcp_server_url` with the server she meant to stop using.